The one programmer at a community radio station keeps playlist-logging scripts in Python and wants a coding helper saved once, from Python, for reuse whenever a script breaks.

Claude Managed Agents (beta) stores such a helper as an agent, a reusable and versioned configuration. The Python SDK method is `client.beta.agents.create(...)`, called on a configured SDK `client`:

```python
agent = client.beta.agents.create(
    name="Coding Assistant",
    model="claude-opus-5-6",
    system="You are a helpful coding agent.",
    tools=[
        {"type": "agent_toolset_20260401"},
    ],
)
```

Here `name` and `model` are the required arguments, `system` sets the persona, and `agent_toolset_20260401` is the pre-built toolset that lets the agent write code, read files and search the web. Python is not the only route: curl and the `ant` CLI can create an agent as well.